When work in a Claude Agent SDK session is handed off, whether its file edits can be rewound depends on what did the editing. A skill with `context: fork` that runs in the foreground has its edits recorded. A subagent's edits are left out of tracking. An app that delegates file changes to subagents should therefore not count on file checkpointing, and its `rewindFiles()` (TypeScript) or `rewind_files()` (Python) method, to undo those changes.